**A computer toolset instance as context manager and tool**

A computer toolset instance in the Claude Python SDK (beta) opens in a `with` statement and is then listed directly in the tool runner's `tools`. `MyDesktop` below is a subclass of `BetaAbstractComputerToolset20260801` that implements `type` and `key`, which makes `confirm` required. `display` is your desktop wrapper, and `ask_user()` is your own function that asks a person.

```python
from anthropic import Anthropic

client = Anthropic()
with MyDesktop(
    display,
    confirm=lambda context: ask_user(f'Allow the "{context.member}" tool?'),
) as desktop:
    runner = client.beta.messages.tool_runner(
        model="claude-opus-5-6",
        max_tokens=1024,
        tools=[desktop],
        messages=[
            {"role": "user", "content": "Open the calculator and compute 17 * 23."}
        ],
    )
    for message in runner:
        print(message)
```